The user management endpoints of the Claude Admin API give a Claude Enterprise (claude.ai) organization programmatic control over its people. With them you can list members and look one up by email address, change a member's role, and remove members. A beta endpoint signs a member out everywhere without removing them. The same endpoints send and withdraw invites, manage the enterprise's groups and their membership, and read the organization's custom roles.